Free users of a crossword-construction site can ask Claude to fill a tricky grid. The owner turned the reasoning depth down and assumed that fixed the cost per request, but token use still differs from one puzzle to the next.

The setting she changed, `effort`, guides how deeply Claude thinks and does not guarantee a token count. The hard ceiling on thinking costs is `max_tokens`, which caps a request's total output: thinking and response text combined. Since both draw on the same allowance, the value has to be high enough to leave room for the reasoning and for the finished grid.

When a response reaches the cap, it stops and reports:

```text
stop_reason: "max_tokens"
```

Her code can check for that value to detect a grid that was cut off.